Someone watching an agent in a chat window may see it start calling tools with no introduction and then stay quiet for many steps. Claude Fable 5.2 does this at times on long agentic turns, writing little that is addressed to the user. The gap matters most in interactive settings, where frequent word from the model is most valuable. Diagnosis begins on the client side, by checking whether the model's progress updates are reaching the application at all.